**Q: I've heard that veloVI can tell you how uncertain its velocity estimates are, rather than giving only a single value. Is that true?**

Yes. According to the veloVI reference in the scvi-tools skill of Anthropic's bio-research plugin, veloVI, a deep learning approach to RNA velocity, provides uncertainty estimates. With a trained model `vae`, created as `vae = scvi.model.VELOVI(adata)`, the reference makes this call:

```python
velocity_mean, velocity_std = vae.get_velocity(
    n_samples=100,
    return_mean=True,
    return_numpy=True
)
```

The result is unpacked into two values: `velocity_mean` holds the velocity, and `velocity_std` is what the reference treats as the uncertainty. Note the sample count. The reference uses `n_samples=100` for this uncertainty step, whereas its ordinary velocity call is `vae.get_velocity(n_samples=25)`. Both `return_mean` and `return_numpy` are set to `True`.